**What happens to a timed-out command in a Claude Code cloud session**

Hitting a timeout doesn't have to end a long build or test run in an Anthropic-hosted Claude Code cloud session. Claude Code can shift the command into the background, where it may continue until Claude Code stops it at a separate background time limit. To extend that limit, along with the foreground default, choose a value greater than `1800000` milliseconds for `BASH_DEFAULT_TIMEOUT_MS`.